The term dynamic filtering refers to a feature of Claude's web search and web fetch tools in their `_20260209` and later versions. These versions run code execution internally and use it to apply filters to search results. Because the feature depends on that code execution step, the versions that have it are not eligible for Zero Data Retention (ZDR) by default.